**Q: `/deep-research` is neat, but I'd love something like it for my own recurring task. Can I make one, and would it get its own slash command?**

Yes on both counts. `/deep-research` is a dynamic workflow bundled with Claude Code: a JavaScript script that orchestrates many subagents in the background. For a task of your own, describe it and have Claude write a workflow.

Once a run does what you wanted, save it as your own command. Saved workflows become commands the same way the bundled one is, and they appear in `/` autocomplete alongside `/deep-research`.

Dynamic workflows are available on all paid plans, with Anthropic API access, and on Amazon Bedrock, Google Cloud's Agent Platform, and Microsoft Foundry. On Pro, enable the Dynamic workflows row in `/config`.